**Tab members at a glance: inputs and effects**

`new_tab`, `list_tabs`, `switch_tab` and `close_tab` manage tabs in the Claude API's browser use tool (`browser_toolset_20260801`).

| Member | Input | Effect |
| --- | --- | --- |
| `new_tab` | none | Opens a tab and activates it |
| `list_tabs` | none | Reports the tab inventory |
| `switch_tab` | `tab_id`, required | Activates that tab |
| `close_tab` | `tab_id`, required | Closes that tab |

When any of them succeeds, your application replies with exactly one `browser_state` block, the content block that reports open tabs. The result contains no text and no image.